**Use one set of rates for all Claude models you compare**

A cost comparison between Claude models calls for the same kind of rate on every model. Price all of them one way or all of them the other, and never one model at the discounted rate next to another at full price. The two kinds to keep apart are standard rates and the rates of the Batch API, which handles requests asynchronously and charges half as much for input and output tokens.